Academic integrity is a topic in Lesson 4 of Claude Academy's AI Fluency for Educators course, which takes up the challenge of maintaining it when students also have access to AI. The lesson's emphasis is on assessment design: AI fluency helps educators create assessments that promote authentic learning. In the lesson's knowledge check quiz exercise, educators discuss their approach to academic integrity with the AI while setting up the task.